**"Report, block, and remove content from Claude"**

"Report, block, and remove content from Claude" is the Claude Help Center page for content removal requests related to web search, the feature through which Claude brings live internet content into chats in the Claude apps. The page is located at https://support.claude.com/en/articles/10684638. General web search questions and support requests belong on a different page, Online Safety Contacts.